The prerequisites for Claude Managed Agents, Anthropic's configurable agent harness in beta, form a short list:

1. Credentials, either for the Claude API or for a cloud platform that offers Managed Agents.
2. A beta header on every request sent to a Managed Agents endpoint.
3. An organization that does not have HIPAA readiness enabled, when sessions use cloud or self-hosted sandboxes.

The beta header value is `managed-agents-2026-04-01`, unless a specific feature's page gives other header instructions.